**Where does our admin set the effort level for Claude Tag? I can't find it.**

There is nothing to find, because effort level is not configurable in Claude Tag. When you tag `@Claude` in Slack, the session runs at the default effort of the model it is using. Most Claude Code settings on your machine have a channel-wide counterpart that an admin sets, but effort level is one of the few with no counterpart. The effort level you chose locally doesn't carry over either, as the session runs in a sandbox that can't read your machine. It continues to apply when you run Claude Code in your terminal.